While drawing up a list of cloud resources for a Claude Gateway rollout on Google Cloud, an architect named Hana asks whether she must plan for a load balancer and obtain a TLS certificate. Her team uses the Claude Gateway Terraform module for Cloud Run from the anthropics/claude-code repository.

With the module's default internal-only ingress (`INGRESS_TRAFFIC_INTERNAL_ONLY`), she needs neither. The `public_url` value in `gateway.yaml`, the gateway's configuration file, stays the service's `run.app` URL, and that address carries a Google-managed certificate.

One limit belongs on her list. Internal ingress by itself does not let corporate on-prem clients reach `run.app`. Developers working from the office network need extra private-access networking, owned by the operator or network team, which Cloud Run does not create.